Every supplier to Jun's bike shop wants money a different way. One takes a bank transfer, another insists on a paper check, a third charges his card, and the distributor makes him log in to its website. He loses time jumping between them with a single unsorted list.

The ap-processor skill in Anthropic's Small Business plugin instructs Claude to group a proposed payment run, the set of bills to be paid together, by how each vendor gets paid. It names four groups: ACH (an electronic bank transfer), check, card, and vendor portal.

The grouping serves the person who does the paying. Under this skill Claude stages and proposes, and the owner executes the payment in their bank or ledger. Jun would see his ACH vendors together, his check vendors together, and likewise for card and vendor portal, and would then make the payments himself.